The `morning-plant-pulse` skill in Claude for Manufacturing maintains one Operations Command Center dashboard per site, with a 14 and 30 day trend. The first run creates the dashboard, and every later run updates that same one. To locate it, the skill looks first for the stored URL on the `## Dashboards` line of the Open work page, and next tries a lookup by exact title. It creates a dashboard only when neither of these finds an existing one.